**Q: What's the one argument I can't skip in `provider "anthropic"`, and where do I get its value?**

On the Claude API, it's `organization_id`. The Anthropic Terraform provider requires it in every provider block, so a configuration with several blocks needs it in each one.

```hcl
provider "anthropic" {
  organization_id = "00000000-0000-0000-0000-000000000000"
}
```

You can find the ID in two places. The Claude Console shows it on the Organization settings page (https://platform.claude.com/settings/organization), and the command `ant auth status` prints it in its output. This requirement is specific to the Claude API. The cloud platforms use other provider arguments.